**A table keyed on the wrong column**

A crossword-puzzle publisher stores only an ID and a timestamp for each event it pulls from the Activity Feed. Now a developer wants to prove that those events were logged and looks for a way to ask by ID.

No such lookup exists. The inclusion proof endpoint of the Access Transparency transparency log (in beta, for eligible customers), `GET /v1/compliance/transparency_log/inclusion` on the Compliance API, cannot be queried by activity ID. It takes `leaf_index`, the event's position in the log, which arrives on the event itself as `transparency_log_leaf_index`. The proof, a list of Merkle sibling hashes, is then checked against the event bytes that the publisher fetched from the feed. The storage job should keep two more things for each event: the leaf index to request the proof with, and the fetched event bytes to verify it against.